# Worked example: preparing Claude for M365 on Vertex AI direct

Priya, an IT admin, wants the Claude for M365 Office add-ins to call Google Cloud Vertex AI directly. On this path, called Vertex AI direct, the add-in authenticates through Google OAuth.

She begins in her shell by adding the financial services marketplace and installing the deployment plugin from it:

```bash
claude plugin marketplace add anthropics/financial-services
claude plugin install claude-for-msft-365-install@claude-for-financial-services
```

Inside Claude, she starts the wizard:

```
/claude-for-msft-365-install:setup
```

Her laptop has no Node.js. The wizard checks for it and prompts her to install it, because the Vertex AI path needs Node.js for manifest generation and validation. The Bedrock path has the same requirement.

The Google side includes one step that Priya performs by hand. A Google OAuth client has to be created in the GCP Console, which is not automatable via CLI, so the wizard walks her through it. The wizard also enables the Vertex AI API and captures the OAuth client ID and secret for the manifest. It generates the manifest and handles Azure admin consent, and the add-in is then ready for tenant-wide deployment.

Priya notes two standalone commands for her team's runbook:

```
/claude-for-msft-365-install:manifest
/claude-for-msft-365-install:consent
```

The first generates a customized add-in manifest XML. The second generates the Azure admin-consent URL for the add-in's app registration.